**Q: I think the Qonto integration for Claude has one tool for creating a card and a different one for requesting a card. Did I get that right?**

You did. Qonto MCP, listed as the Qonto plugin in the Claude marketplace, brings a Qonto business account into Claude, and its tool list names `create_card` and `create_card_request` as separate tools. The card tools include two more: `change_card_status` and `get_card_iframe_url`. That makes four card-related names in the list. The listing describes the capability as managing debit, virtual, and flash cards once Qonto MCP is connected, and it says that every action runs with the same access the user already has in the Qonto app.